**Should I cap how many tools Claude calls in parallel so I don't blow past that 20-block cache limit?**

On the Claude API you don't need a cap for that reason. The limit you mean is the prompt caching lookback window: from each `cache_control` breakpoint, the system checks at most 20 positions for an entry that a prior request wrote. A run of consecutive `tool_use` blocks occupies one position in that count, and a run of consecutive `tool_result` blocks occupies one as well. A turn with 30 back-to-back calls followed by 30 back-to-back results therefore spends two positions on those runs, and the parallel calls alone won't push the previous request's entry out of range. Other blocks added in the turn still use up positions.